**`stop_reason` handling in the PTC agent loop**

`response.stop_reason` controls the agent loop in the Claude Cookbook's November 24, 2025 Python tutorial on programmatic tool calling (PTC), the Claude API beta (`advanced-tool-use-2025-11-20`) that lets Claude's code call tools. The loop expects `"end_turn"` or `"tool_use"`. Any other value is treated as unexpected: the loop prints it and returns without another request. The text it returns comes from the first `BetaTextBlock` in the response, or from a fallback string that names the stop reason when no text block exists.

```python
else:
    print(f"\nUnexpected stop reason: {response.stop_reason}")
    final_response = next(
        (block.text for block in response.content if isinstance(block, BetaTextBlock)),
        f"Stopped with reason: {response.stop_reason}",
    )
```